**Receiving Zoom events and authenticating: which skill applies**

Event notifications from Zoom can arrive by HTTP push or over a WebSocket with low latency, and the partner-built Zoom plugin in Anthropic's knowledge-work-plugins repository routes each differently. Pushed HTTP notifications lead to the `zoom-webhooks` skill. The WebSocket option leads to `zoom-websockets`. Implementing OAuth, whichever grant type is involved, leads to `zoom-oauth`. All three routes are set out in the plugin's cross-product reference skill, `zoom-general`.